**What does a single saved report entry look like, and which fields does it carry?**

In Anthropic's small-business plugin, the report-builder skill's `saved_reports.md` file gives this template:

```
### <Report name>
Created:   <YYYY-MM-DD>
Last run:  <YYYY-MM-DD>
Cadence:   <one-off | weekly | monthly | quarterly>

<the full spec, in the format from report_spec.md>

Revisions:
  <YYYY-MM-DD> — <what changed and why>
```

An entry opens with the report's name as a `###` heading. Two dates follow, Created and Last run, both written as YYYY-MM-DD. Cadence, meaning how often the report runs, takes one of four values: one-off, weekly, monthly or quarterly. The full spec comes next, in the format defined by `report_spec.md`, and the Revisions list closes the entry with dated lines recording what changed and why.